Summing the costs of all threads in a Claude Managed Agents (beta) session can produce a total that differs from the session's reported cost. Two things cause the gap: thread figures are rounded independently of one another, and the charge for the session's running time isn't included in them. The figure to trust is `list_cost` in the session's own `usage`. The thread-level values come from `list_cost` and `active_seconds` in each thread's `usage`, named `listCost` and `activeSeconds` in Java and PHP, or `ListCost` and `ActiveSeconds` under `Usage` in C# and Go.